Called on the `stream` object that `client.messages.stream()` opens in the Claude API Python SDK, `get_final_message()` hands back the whole message once the text has been streamed. The call goes inside the `with` block, after the loop over `stream.text_stream`, the iterator of text fragments. The returned message carries usage, so `usage.output_tokens` gives the number of output tokens.

```python
with client.messages.stream(
    model="claude-opus-5-6",
    max_tokens=64000,
    messages=[{"role": "user", "content": "Describe a lighthouse"}]
) as stream:
    for text in stream.text_stream:
        print(text, end="", flush=True)

    final_message = stream.get_final_message()
    print(f"\n\nTokens used: {final_message.usage.output_tokens}")
```